**Multi-component plugin commands**

Multi-component plugin commands are a pattern described in `plugin-features-reference.md`, a reference file of the command-development skill in the plugin-dev plugin (GitHub repository anthropics/claude-plugins-official). The term refers to Claude Code slash commands, bundled in a plugin, that coordinate several of the plugin's components within one command. The reference's example brings together a plugin script, a plugin agent, a plugin skill and a plugin template. Its stated use case is "Complex workflows leveraging multiple plugin capabilities".